Lena, a graduate student in climate science, wants Claude to query a weather data service that gave her a single secret key. She has seen long guides about browser sign-ins and wonders whether her MCP server needs any of that.

The auth reference of the `build-mcp-server` skill in Anthropic's mcp-server-dev plugin describes three tiers. Tier 1 is no auth or a static API key. Tier 2 is OAuth 2.0 via CIMD (Client ID Metadata Document), the preferred OAuth method. Tier 3 is OAuth 2.0 via Dynamic Client Registration (DCR).

Lena belongs in Tier 1. She provides the key once at setup, and the server reads it from an environment variable:

```typescript
const apiKey = process.env.UPSTREAM_API_KEY;
if (!apiKey) throw new Error("UPSTREAM_API_KEY not set");
```

This works for local stdio servers, MCPB bundles (local servers packaged with their runtime) and remote servers alike. The reference adds: "If this is all you need, stop here."